Whether Claude apps gateway's own principal (the ECS task role or EKS IRSA role) needs an Amazon Bedrock policy depends on how each upstream signs its requests. An upstream that assumes a second IAM role uses that role for all Bedrock traffic, even the free `CountTokens` request behind spend metering, so nothing from that upstream relies on the principal's Bedrock permissions. The policy stays necessary only for a Bedrock upstream that lacks the `assume_role` setting, which gateways support from Claude Code v2.1.281.